**OneSignal plugin: diffs and secrets**

The OneSignal plugin for Claude Code, which installs the OneSignal SDK and sets up push credentials in a developer's app, has two stated practices for handling a project. According to its listing in the Claude plugin marketplace, every file change is shown as a diff for the user's approval first. The listing also says that secrets stay in environment variables.